**Q: How do I see which tools were used, and how often, during a skill-creator run?**

Open `<run-dir>/outputs/metrics.json`, where `<run-dir>` is the run's directory. In Anthropic's skill-creator plugin (`anthropics/claude-plugins-official`), `metrics.json` is the output of the executor agent. Its `tool_calls` object gives a count per tool type, such as Read, Write, Bash, Edit, Glob and Grep, and `total_tool_calls` is the sum of all tool calls:

```json
"tool_calls": {
  "Read": 5,
  "Write": 2,
  "Bash": 8,
  "Edit": 1,
  "Glob": 2,
  "Grep": 0
},
"total_tool_calls": 18
```

The six counts in this sample add up to 18, and Grep is listed with a count of 0.